A puzzle publisher uses the Claude API to verify that hard logic grids have a single solution. On the toughest grids, the response comes back with no verdict at all: Claude's thinking, the reasoning it does before answering, has used the entire `max_tokens` limit, which thinking and text share. The publisher's script responds by sending the puzzle again from the beginning, and that repeats work already done. Resumable Messages is the feature for this case. When thinking uses all of `max_tokens`, it lets Claude continue the same reasoning in another request. The script can watch for a `stop_reason` of `max_tokens` on a response with no answer text and use Resumable Messages for the follow-up. Raising `max_tokens` also suits requests like these, which need the reasoning.